**Container registries in the default allowlist for Claude Code cloud environments**

The container registries group of the default allowed domains lists hosts that Claude Code cloud sessions can reach under **Limited** network access with **Allow package managers** checked. Docker is represented by registry-1.docker.io, auth.docker.io, hub.docker.com and download.docker.com, among others. The group also holds gcr.io, `*.gcr.io`, ghcr.io, mcr.microsoft.com and public.ecr.aws. Organizations with the unified HIPAA configuration applied should look to that configuration's network access rules.